When Claude Tag sends a request to a Google Cloud API through a connected identity, the Google credential is added at the network boundary rather than inside the sandbox. Not every call succeeds this way, as some Cloud Storage requests don't work through the connection. The component that trades the identity token for the credential and then attaches it to each request is Agent Proxy.